**Why `offline_access` shapes every relink**

A platform that uses Linked billing, part of the Claude Platform OAuth beta, bills requests to a customer through a *connection*: the record that ties the customer's Claude organization to a *user profile* in the platform's organization. Restoring or renewing that connection always involves a new approval, but what precedes the approval varies.

The simplest case is a connection that has already ended, which the Console labels **Unlinked**. Nothing remains to be unlinked, so the platform sends the customer to approve again. It uses the user profile that already exists, because a second profile would divide the customer's usage history in two.

For a connection that is still active, the scope of the original approval decides. A customer who approved `offline_access` has a connection with a refresh token. A customer who didn't approve it has a connection without one.

Without a refresh token, the platform does not unlink. It asks for another approval with the same `scope` and obtains a new access token that way. The exception is a leaked access token: approving again leaves that token unrevoked, so the unlink has to come first.

With a refresh token, the order is always unlink, then approve. What counts is whether the connection has a refresh token, not whether the platform still holds it. Three kinds of credential loss therefore lead to this longer path: the refresh token was lost, the refresh token leaked, or the response of the code exchange was lost.